**Why a restart is part of ending an agent's MCP access**

A held token becomes usable again if the MCP server's entry returns before every server has restarted, so restarting is the third of four steps. First, the entries and toolsets come off the agent and every subagent listed by any of its versions, which fails new calls while one already running may complete. Second, the authorization server refuses those agents and revokes their tokens. Last, other vault credentials for that MCP server are revoked where issued. The author keeps other allowed agents. This sequence stops access under workload authorization grants (beta) in self-hosted Claude Managed Agents.